Whom should a member ask when a notice in claude.ai says that an organization owner must turn the Security posture page on? An Owner can do it, and so can a Primary owner or someone whose custom role has **Owner access**, because all three see a **Turn on** button. The notice goes to members whose access comes solely from a custom role's **Security posture** row (**Can view** or **Can manage**). In this state no viewer gets results, and all of them read **Security Center is off**.